When Anthropic has verified the identity of a plugin's developer, the Claude marketplace can show that plugin with the Verified developer tier. The stated meaning of the tier concerns who the developer is: plugins marked Verified come from developers whose identity has been verified by Anthropic. One plugin that holds this tier is Pyvar Arch API Gateway, which covers the architecture of the pyvar API gateway.